The retirement entry for Claude Fable 5, Anthropic's legacy Fable model on Claude Platform, reads "Not sooner than June 9, 2027." This wording sets a lower bound and does not name the day on which the model will actually be retired. Since Claude Fable 5 was released on June 9, 2026, the bound falls one year after launch. The model, called as `claude-fable-5` on the Claude API, has the status Active (legacy), and Claude Fable 5.2 is the current Fable model.